`span.outcome_evaluation_end` closes one grading pass in a Claude Managed Agents (beta) session with an Outcome, the setup in which a grader agent checks a writer agent's artifact against a rubric. Two fields on the event matter to a client: `result` holds the grader's verdict, such as `satisfied` or `needs_revision`, and `explanation` holds its feedback text. With the Anthropic Python SDK both are read as attributes.

```python
with client.beta.sessions.events.stream(session.id, betas=["managed-agents-2026-04-01"]) as stream:
    for ev in stream:
        if ev.type == "span.outcome_evaluation_end":
            print(ev.result)
            print(ev.explanation)
```